**Q: I'm new to this, but my understanding was that the Hex plugin for Claude is only a search box for Hex projects. Have I got that right?**

Only partly. Finding Hex projects is one of two things that the Hex plugin for Claude offers. The other is answering questions with the Hex agent. The plugin's listing in the Claude marketplace puts both uses in one sentence: "Find Hex projects and answer questions with the Hex agent." Someone using it can look for a project in their Hex workspace, and they can also get a question answered by the Hex agent. Both uses come from connecting Claude to your Hex workspace, which the listing describes as a way to get data insights directly in Claude.